The team behind a wedding-planning marketplace refers to its encryption keys by friendly names, and it gave the newest one the alias `anthropic-cmek`. In the Claude Console's **Add key** form, the key doesn't show up in the list, so a developer reaches for the ARN of that alias.

Anthropic rejects alias ARNs when adding customer-managed encryption keys (CMEK) on Claude Platform on AWS. Giving the key an alias is fine, but the **KMS key ARN** field takes the ARN of the key itself. The developer opens the key under **Customer managed keys** in the AWS KMS console and copies its ARN. Back in the Claude Console, she clicks **Enter ARN manually**, pastes it, and clicks **Add**. Had the key been listed, she could have selected it directly. A multi-Region key would be rejected as well.